If project-only aliases and functions fail to load in a sandboxed Claude Code session on macOS or Linux, or variables go missing in Claude Desktop, the explanation dates to December 16, 2026. For the variables, `env` in settings is where to define them. The underlying change came in Claude Code 2.1.349, which made sandboxed sessions execute shell startup files in an empty folder.